Usage-based Claude Enterprise plans, including the one with the single Enterprise seat, have no usage limits at the plan level or the seat level. They also come with no included token allowance. Usage is billed on actual consumption instead of being capped at a fixed amount. The exception is a seat-based Enterprise plan with Standard and Premium seats, where usage limits do apply.